**Q: We share a Slack channel with a vendor, and when I @-mention Claude there, nothing happens. Not even an error. Is it broken?**

Most likely it's working as configured. A channel your Slack workspace shares with another company is a Slack Connect channel, and Claude Tag, the Claude app in Slack, decides whether to answer there from the **How should Claude work in channels with guests** setting. That same setting governs channels that include guests. Its default value is **Restrict**, under which Claude doesn't answer in a Slack Connect channel and posts no notice when someone mentions it, which explains the silence. Under **Channel only** or **Full access**, Claude answers. Other conditions can still keep it quiet, such as the **Enable Claude Tag** switch being off.